**Q: What should our approvers be judging an agent on?**

Anthropic's forward deployed engineering (FDE) team calls this the acceptance criteria, and its playbook lists six areas:

- **Accuracy targets:** how they are measured, including sampling coverage and regression testing.
- **Critical errors:** mistakes the agent must never make or that must always be caught.
- **Human-in-the-loop checkpoints:** guardrails on high-risk or irreversible actions.
- **Entitlements:** what the agent can read, what it can write to, and what stays human-only.
- **Interaction:** how it is triggered, where users see its output, and how they escalate or override it.
- **Business metrics:** leading and lagging measures, and how each will be baselined.

Together these are everything the approvers will judge the agent on.